**Quick check: Video Merger can also tell me what's in my MegaScenes library and how many credits I have left?**

That's correct. Joining videos is the main job of Video Merger, a plugin in the Claude marketplace that combines 2 to 10 MegaScenes library videos into one MP4, but it has two lookup abilities as well. It can list the videos in your MegaScenes library, and it can show your account along with your credit balance. Since a merge draws only on videos already in the library, the list shows you which clips are there to pick from.